Enrolling in a program is an action that the end-user represented by a Claude API user profile can take by way of an Action URL, a link leading the profile's end customer to the Verification Portal. Such actions are discriminated by their `type` field, and enrollment is marked with this value:

```
type: "enroll_end_user"
```

The object that holds this value and stands for the end-user's enrollment is called `UserProfileEnrollEndUserAction`.